# License families in the `oss-review` skill

The `oss-review` skill, from the ip-legal plugin in Anthropic's claude-for-legal repository, sorts every dependency into one of six buckets. Classification begins with the actual license text, because package manager metadata can be out of date and LICENSE files can be wrong. The skill's examples are a file reading MIT above headers reading GPL, and a README claiming Apache where no license file exists.

**Permissive** licenses are MIT, BSD-2-Clause, BSD-3-Clause, Apache-2.0, ISC, Zlib and Unlicense. They call for attribution and for preserving the license text. Apache-2.0 adds a patent grant and a NOTICE requirement.

**Weak copyleft** covers LGPL-2.1, LGPL-3.0, MPL-2.0, EPL-1.0, EPL-2.0 and CDDL. Source disclosure applies at the level of the file or the library, and linking rules vary.

**Strong copyleft** covers GPL-2.0, GPL-3.0, AGPL-3.0, OSL and, depending on version, EUPL. These require broad source disclosure, and AGPL extends to network use.

**Public domain dedications** are CC0, Unlicense and WTFPL. They typically impose no obligations, though some are contested in jurisdictions that do not recognize dedication to the public domain. Unlicense appears in both this bucket and the permissive one.

**Non-OSI source-available** licenses are SSPL, BUSL, Commons Clause, Elastic License, Confluent Community and the fair-source family. The skill states that these are not open source. They restrict commercial use, competing-service use or both, so the specific license has to be read.

**Other / custom / unknown** collects vendor-specific and proprietary terms, packages with no license file, and conflicts between the license file and the headers. The instruction for this bucket is to stop and not to treat the package as permissive by default.